`user.message`, `user.interrupt` and `user.define_outcome` are the three Claude Managed Agents events that direct an agent's work. The first delivers a message from the user. The second interrupts the agent while it is running. The third begins an iterate loop in which the work is graded against a rubric. All three go to the session through one endpoint, `POST /v1/sessions/{id}/events`, and the event type tells them apart.